**Confirm open items in the ticket itself**

An item marked as still open in a status post should be verified where it is tracked: go to its ticket and look at the state shown there. This step comes before the post is forwarded, and it applies to every item listed that way. It is part of using the weekly status digest from Claude Tag, the draft that Claude, added to a team's channel as @Claude, posts on a schedule for the team to review.